**Q: Our MCP tunnel proxy logs `request completed`, but with status 421 on one server and a redirect on another. Is the proxy generating those? Which proxy setting do I change?**

Those statuses come from your MCP servers. The proxy for MCP tunnels in Claude Enterprise hands back the server's response unchanged, so the correction belongs in the server's settings or in the connector URL.

For 421, the server is refusing the `Host` header. Add the host and port of the route's internal URL, such as `docs-mcp.example.corp:8080`, to the server's allowed hosts.

For 301, 302, 307, or 308, edit the connector URL so that it holds the final path, with any trailing slash included.